Sejal Parikh, a Staff Product Manager at HubSpot, relies on a writing style guide skill that keeps every draft from Claude sounding like Parikh's own writing. Parikh's context is stored in an Obsidian vault, which Parikh says makes it possible to move between Claude Code and Claude Cowork without losing anything. Both habits were described in Anthropic's Q&A with HubSpot leaders on scaling Cowork.